**Q: If I reply to a session that's mid-task from Claude Code's agent view, does it interrupt Claude? I sent a slash command that's normally instant and nothing happened.**

An ordinary reply doesn't interrupt. When you reply to a working session from the peek panel (`Space` on a row in `claude agents`, research preview), the reply joins the session's message queue and takes effect when queued input does.

Four commands run right away: `/model`, `/effort`, `/rename`, and `/usage`. Other commands wait for the turn to end, even ones that run as soon as you type them at a session's own prompt, which explains your delay. A reply that is exactly `/stop` is handled separately and stops the session at once, except in a shell job, where it goes to the command's terminal.